To find out who changed a file most recently, a user can ask Claude "Who last modified this file?" Pull requests are covered by "Show me pull requests in progress" and "What's the status of my open pull requests across all repos?" For assigned work there is "Show me issues assigned to me", and for history there is "Summarize recent commits on the main branch". These five questions about repositories and project management data are the example prompts in the marketplace listing for the GitKraken plugin, meant for use once that plugin is installed.